**First day with Claude on Foundry in Python. How does the client know which of my Foundry resources to talk to?**

You tell it when you create the client. `AnthropicFoundry`, the Foundry client in the Anthropic Python SDK, accepts an argument called `resource`, and its value is the name of your Foundry resource as a string:

```python
from anthropic import AnthropicFoundry

client = AnthropicFoundry(
    api_key="...",
    resource="my-resource",
)
```

Replace `"my-resource"` with your own resource name. The argument goes in the constructor next to your credentials, whether you authenticate with `api_key` as shown here or with Azure AD (Microsoft Entra) through `azure_ad_token_provider`. The async client, `AsyncAnthropicFoundry`, takes `resource` in the same way.